**The two programs behind slide previews**

A developer running Claude inside a sandboxed environment wants pictures of the slides it builds and asks which outside programs do the rendering. The pptx skill in Anthropic's anthropics/skills repository names two among its dependencies.

The first is LibreOffice, whose command is `soffice`. The skill says it is auto-configured for sandboxed environments through `scripts/office/soffice.py`, and the skill's conversion command calls that script:

```bash
python scripts/office/soffice.py --headless --convert-to pdf output.pptx
```

The second is `pdftoppm`, which comes from Poppler. It takes the PDF that LibreOffice produced and writes JPEG images of the slides:

```bash
pdftoppm -jpeg -r 150 output.pdf slide
```

Both programs are needed for the skill's visual check, because LibreOffice supplies the PDF and Poppler's `pdftoppm` supplies the images that Claude inspects.